A program that fails in Claude Code's Bash sandbox may need a folder or host that the sandbox doesn't allow by default. Granting that access is the first fix to attempt, since the command then remains sandboxed. In `~/.claude/settings.json`, list folders in `sandbox.filesystem.allowWrite` (created beforehand on Linux and WSL2, kept off `$PATH` and away from shell startup files) and specific websites or servers in `sandbox.network.allowedDomains`, remembering that a command can send anything it reads to an allowed host. Only after that should you turn to `sandbox.excludedCommands`, which runs the command with no sandbox limits.